Eight sections organize a new hire's plan from before arrival through the first 90 days. They are Pre-Start (Before Day 1), Day 1, Week 1, 30-Day Goals, 60-Day Goals and 90-Day Goals, then Key Contacts and Tools Access Needed. Above them sits a heading with the person's name and role and a line giving start date, team and manager. This Markdown document is what the `/onboarding` skill produces in the `human-resources` plugin, Anthropic's HR plugin in the anthropics/knowledge-work-plugins repository on GitHub.